**Handing out MCP servers without locking users out of their own**

Suppose an administrator wants everyone running Claude Code to have the company's remote MCP servers, but does not want to stop people from connecting servers of their own choosing. Deploying `managed-mcp.json` would be the wrong fit, because under that file the servers users configure in Claude Code don't load. The additive option is the `managedMcpServers` managed setting, which supplies the organization's remote servers on top of each user's own. Versions of Claude Code before v2.1.259 ignore it.